**What happens to last turn's saved point?**

In a code-review companion for hobby game developers, chats grow one exchange at a time. The developer flags the newest message for reuse on each request, then worries that the point saved on turn four becomes worthless once turn five is flagged.

With prompt caching in the Claude API, it stays useful. A breakpoint is a `cache_control` marker that ends a cached prefix, and in a multi-turn conversation it goes on the last content block of the latest turn:

```json
messages[-1].content[-1].cache_control = {"type": "ephemeral"}
```

Earlier breakpoints remain valid read points. The turn-five request begins with the same bytes that were cached through turn four, so it can read that prefix, and turn six can in turn read through turn five. Cache hits accrue incrementally as the conversation grows. A byte changed earlier in the prompt would still invalidate every breakpoint at or after that position.